While building a help-desk assistant that should keep notes between tickets, a developer starts drafting a long JSON schema that describes note-saving operations. The memory tool on Claude Platform removes that work. It is an Anthropic-provided tool, so no input schema is defined for it. One entry holds the whole configuration: a `type` of `memory_20250818` and a `name` that must be `memory`.

With the Python SDK and `claude-opus-5-6`, the request looks like this:

```python
import anthropic

client = anthropic.Anthropic()

message = client.messages.create(
    model="claude-opus-5-6",
    max_tokens=2048,
    messages=[
        {
            "role": "user",
            "content": "Help me respond to this customer service ticket.",
        }
    ],
    tools=[{"type": "memory_20250818", "name": "memory"}],
)
```

The developer still writes a client-side handler that runs the file operations Claude requests, but the request side needs nothing beyond that entry.